**Round 6 looks lucky, round 7 matches round 2**

Two awkward results can appear while tuning a Claude-powered app against an eval. In round 6, with few repeated runs (reps) behind the numbers, the test score climbs while the train score slips. That could be chance, so the change is not kept until another run reproduces it. Round 7 then scores level with round 2, and round 7 wins because it came later. In `/claude-api hillclimb`, these are the second-run condition and the tie preference.